**Sending Claude's OAuth calls through the tunnel when the auth server is IP-allowlisted**

An organization that would rather not allowlist Anthropic's egress IP ranges can route Claude's backend OAuth traffic (discovery, client registration, token exchange) through MCP Tunnels, a private beta feature. The browser-facing `/authorize` endpoint stays on the existing allowlisted hostname. For this to work, the MCP server has to advertise the tunneled auth server as its authorization server, with both values on tunnel hostnames:

```json
{
  "resource": "https://mcp.<tunnel-id>.tunnel.anthropic.com",
  "authorization_servers": ["https://auth.<tunnel-id>.tunnel.anthropic.com"]
}
```

That JSON is what the MCP server returns at `/.well-known/oauth-protected-resource`.